**Picking the right ID for a connector lookup**

Entries from Claude Enterprise's beta Connectors API (part of the Admin API) identify members by user ID, name, and email address wherever they mention one. Identifying the connector depends on the record at hand. Starting from a request or a block, read `directory_connector.id`, which fills `{directory_connector_id}` in the `connector_requests` and `connector_request_blocks` paths. Starting from one of the organization's connectors, read its `id`, which fills `{connector_id}` in the `connectors` paths.